**Our egress firewall allowlists `api.anthropic.com`. We're moving to Claude Models on Google Cloud (Anthropic managed). Is that still the host our Claude traffic goes to?**

No. With Claude Models on Google Cloud (Anthropic managed), API requests go to `claude.googleapis.com`, which takes the place of `https://api.anthropic.com`. The base URL for workspace-scoped calls spells out your Google Cloud project, the location, and your workspace ID:

```text
https://claude.googleapis.com/v1/projects/{project}/locations/global/workspaces/{workspace}/invoke
```

After `/invoke` comes the same path you already use on the Claude API. A Messages API call for project `my-project-id` and workspace `wrkspc_01AbCdEf23GhIj` therefore targets:

```text
https://claude.googleapis.com/v1/projects/my-project-id/locations/global/workspaces/wrkspc_01AbCdEf23GhIj/invoke/v1/messages
```

Seeing `/v1/` twice is expected: one starts the base URL and the other belongs to the appended Claude API path.